An infrastructure engineer at a seed catalog company told the Java developer that the plant-care blurb writer would use Claude on Amazon Bedrock, then added that the endpoint hadn't been decided. The developer searched for a second Bedrock dependency in order to be ready for either answer.

One dependency is enough. `com.anthropic:anthropic-java-bedrock`, added alongside `anthropic-java` in the Anthropic Java SDK, serves both Bedrock endpoints. The choice is made in code, through the `Backend` class handed to the client. `BedrockMantleBackend` is for the `bedrock-mantle` endpoint. `BedrockBackend` is for the `InvokeModel` API on the `bedrock-runtime` endpoint.

```java
// bedrock-mantle
AnthropicClient mantleClient = AnthropicOkHttpClient.builder()
    .backend(BedrockMantleBackend.fromEnv())
    .build();

// InvokeModel API on bedrock-runtime
AnthropicClient runtimeClient = AnthropicOkHttpClient.builder()
    .backend(BedrockBackend.fromEnv())
    .build();
```

Both classes also offer `builder()` as an alternative to `fromEnv()`.